**Turning a fresh fix into a new review test case**

Every bug you fix points back to a pull request that introduced it, and that originating pull request is the one worth adding to your `/code-review` tests. It lets later evals check whether Claude Code's review would have reported the bug at merge time. To record it, run the eval command again after the fix and tell Claude to include that pull request in the saved test set. The command is `/eval-builder`, which is in public beta and requires a Claude subscription, since API keys aren't supported.